How much room should a patent-landscape agent get if it searches the web heavily and runs for hours? A developer at an IP-analytics firm is choosing a spending cap and needs to know what counts against it.

A session budget in Claude Managed Agents (beta) is compared against the session's list cost, a running dollar total at public list rates with three parts:

- **Model tokens**, at each served model's list price
- **Web searches**, at $10 USD per 1,000 searches
- **Session running time**, at $0.08 USD per hour

Suppose a job makes 200 searches and runs for five hours. The searches add $2.00 and the running time adds $0.40, so $2.40 of the budget is used before any tokens are counted. A cap of `"500"` (the amount is in cents, so $5) would leave $2.60 for model tokens.